Sofia, a design systems lead, has just spent a session correcting Claude's draft spec: her preferred headings, her way of recording decisions, her rules for what to leave out. She is saving those corrections in a text file to paste in next time.

Claude Cowork can keep them in a skill instead. A plugin skill such as /design-handoff, which comes with the Design plugin and generates developer handoff specs from a design, is a starting point that she can customize with her own practices and expertise. She can also save the work done in the task as a skill of her own. One prompt covers both routes:

```
Make what we've done in this task so far into a skill, or edit the /design-handoff skill with my feedback.
```

After a few minutes of conversation, the skill runs with her standards from then on.